**A proxy-injected header that decides which organizations can reach Claude**

When a request to Claude leaves a managed corporate network, the network proxy can add an HTTP header naming the organizations that are allowed. On Anthropic's side the header is validated, and an account belonging to an organization missing from the list is denied access. This arrangement of proxy injection followed by Anthropic's check is the mechanism behind Tenant Restrictions, offered to Enterprise plans and Console organizations.